An epidemiologist finds a note saying a patient's symptoms began "March 2021" and giving weight in pounds, while her dataset uses full dates and kilograms. She asks whether extraction will fill in a day or convert the number. Under the clinical-note-extract skill in Anthropic's anthropics/healthcare GitHub repository, Claude is told to do neither. When one or more clear candidate passages exist, an entry is emitted for the best one, or for each one if the schema marks the field `multivalued`. The entry's `value` is what the note states: a number parsed, a date at its stated precision, a string trimmed. The instruction reads "Do **not** extrapolate precision or convert units." Her onset date therefore stays at month and year, and the weight stays in pounds.